`computer_toolset_20260801` and `browser_toolset_20260801` can share one Claude API request, but each may appear only once. The API returns `invalid_request_error` for two entries of the same toolset, for a tool named `computer` next to the computer toolset, and for a tool named `browser` next to the browser toolset. This `tools` array is valid:

```json
[
  { "type": "computer_toolset_20260801" },
  { "type": "browser_toolset_20260801" }
]
```